**Q: I keep seeing an "EDGAR analysts on Archil" demo mentioned among Anthropic's quickstarts. What does it actually do?**

It lives in the GitHub repository anthropics/claude-quickstarts, under `managed-agents/self-hosted-sandboxes/archil/`. The demo runs managed-agent sessions in Archil persistent sandboxes, with the whole SEC EDGAR insider-filing history mounted as a directory. You ask for a profile of a company or a person, and an analyst agent maps the insiders, their roles and trades over time, and the other companies those people file at. The agent works on the data in place on the mounted disk. To cover several subjects, you fan out one analyst per subject. All of the analysts read the same disk, and each one writes its report back to it.